What will a garden center's plant-care chat cost to run? Every question goes to Claude Haiku 5.5 with the same few pages of care instructions, and no prompt comes near 100,000 tokens. The developer needs the rates for Claude Haiku 5.5 prompts up to 100,000 tokens:

| Item | Per million tokens |
| :-- | :-- |
| Input | $0.10 |
| Output | $0.50 |
| 5-minute cache write | $0.125 |
| 1-hour cache write | $0.20 |
| Cache read | $0.01 |

The last three rows belong to prompt caching, where a write puts prompt content into the cache and a read reuses it. Without caching, 1,000 questions at 2,000 input tokens and 200 output tokens each cost $0.20 for input plus $0.10 for output, or $0.30. These figures stop applying once a prompt exceeds 100,000 tokens, where each rate is five times higher.